**The SDK span in Anthropic C# SDK traces**

The SDK span is the OpenTelemetry span that the Anthropic C# SDK records for a call to the Claude API. In a connected trace it holds the middle position: it contains the API span, and it is contained by a span of your own. That outer level appears when your code calls the SDK from inside one of its own spans, which is how API spans get attached to your traces.